Being told that `fallbacks` is an extra input points to either the request's betas or the platform receiving it. First confirm that the request carries an accepted beta for Claude's server-side fallback feature, which retries refusals on another model; the one to send is `server-side-fallback-2026-07-01`. If the platform itself doesn't accept the field, move to client-side fallback. Both situations produce the 400 `invalid_request_error` worded `fallbacks: Extra inputs are not permitted`.